**Recording a science lesson's Performance Expectation word for word**

A differentiated science lesson keeps its standard, called the Performance Expectation, in its exact wording. Anthropic's `k12-lesson-differentiation` skill, published in the anthropics/k12-teacher-skills repository, stores that verbatim standard in two fields of `differentiation.json`:

```
shared.standard_code
shared.standard_text
```

Alongside them, the skill's science mapping labels the lesson's subject by setting `shared.subject` to the string `"Science"`. A summary of the Performance Expectation does not satisfy the mapping, which calls for "the Performance Expectation, verbatim."